**Did Claude get some kind of Microsoft integration in late 2025? I remember seeing something about it but not the details.**

Yes. On October 16, 2025, Anthropic announced two things together in a post titled "Claude and your productivity platforms." The first was that Claude integrates with Microsoft 365. The second was that Claude offers enterprise search, meaning search across the tools that an organization has connected to Claude. Anthropic's stated aim was to bring context from documents, emails and calendar directly into conversations with Claude, so that people spend less time gathering information and more time on decisions and work.